**I uploaded a file in our staging workspace and production can't see it. I thought files were shared across the org?**

They aren't. On Claude Platform, files created through the Files API are scoped to a workspace, and a request can access only resources in the workspace where it runs. A request running in production therefore can't reach a staging file.

Other workspace-scoped resources include Message Batches created through the Batch API and Skills created through the Skills API. Plan for the same separation with those. Prompt caches are isolated by workspace as well, on the Claude API and on some cloud platforms, so there a cache built by staging traffic stays separate from production's.